In Claude for Manufacturing, the quote-build skill handles two kinds of unclear intake data without guessing. If `quantities` holds a single entry but the customer's ambiguous register shows that quantity breaks were requested, Claude quotes the one quantity present, says plainly that the breaks were not captured, and never invents the missing quantity points. If `ambiguous_register` has an entry on a field the quote depends on, Claude quotes against one value, names which value it used, and states the other explicitly instead of silently choosing.